A university library runs bulk Claude jobs to draft catalog abstracts for digitized theses. Staff review them only once a term, so the developer saved each job's ID and planned to fetch the output whenever a reviewer sat down, possibly two months later.

That plan outlasts the retention window. With the Message Batches API, which processes Messages API requests asynchronously, results are available for 29 days after the batch is created. The count begins at creation, not at the moment processing ends. The library should copy the abstracts into its own database soon after each batch reaches the `"ended"` status. In the Python SDK, that means looping over `client.messages.batches.results(message_batch.id)` and storing each succeeded message under its `custom_id`, the label the developer gave the request. Reviewers then read from the library's copy on their own schedule.